Working out a company's colors and font again for each report would repeat the same effort on every page, so Anthropic's Small Business plugin resolves the brand once and saves it. All skills that build an HTML page (an artifact) then draw on one stored set of brand tokens. The saving happens during onboarding with `smb-onboard`: colors and logo go into fields named Brand colors and Logo, and if the website declared a usable font-family, an extra Brand font line is written. These entries live in the `## Business context` block.